A collector address written with `http`, with an IP address, with a port other than 443, or with a `?query`, a `#fragment` or a username and password breaks the rules for registering an OpenTelemetry destination in the Claude API. An address over 2,048 characters does too. A valid one looks like `https://gateway.example.com`. These constraints govern the base URL of the collector's OTLP/HTTP endpoint, which the beta Create a Telemetry Destination call takes as `endpoint_url`.